# Constructor options of the computer toolset (Anthropic TypeScript SDK)

The computer toolset, `computer_toolset_20260801`, is a single `tools[]` entry that gives the model desktop tools such as `screenshot`, `left_click` and `type`. It is one of the beta helpers in the Anthropic TypeScript SDK. You subclass `BetaAbstractComputerToolset20260801` to drive your desktop and pass it an options object that shapes what the model is offered and what may run.

```ts
const desktop = new MyDesktop(backend, {
  configs: { zoom: { enabled: false } },
  toolConfigs: { cache_control: { type: 'ephemeral' } },
  confirm,
});
```

Here `MyDesktop` is your subclass, `backend` is whatever reaches the desktop, and `confirm` is a function you write.

**`configs`** works per tool. The entry above switches off `zoom`.

**`toolConfigs`** applies to the toolset's entry as a whole. The value above places `cache_control` on the `tools[]` entry.

**`confirm`** is an approval callback, consulted ahead of each call. Approval is strict: the call goes ahead only when the answer is `true`. Every other answer counts as a refusal, and an exception thrown by the callback refuses the call as well. To choose the words of the refusal, throw `ToolError`.

Leaving `confirm` out removes the approval step entirely, so calls run with no question asked, and that includes clicks. The omission is allowed only in some configurations, because the constructor insists on a `confirm` whenever `type`, `key` or `hold_key` is enabled.